**Q: We serve three regions, and the region is part of our MCP server's URL. In the MCP Registry, can I offer a list of regions with one as the default?**

Yes. URL template variables are the `{curly_braces}` placeholders in the `url` of a `remotes` entry in `server.json`. Besides `description` and `isRequired`, the MCP Registry (currently in preview) supports additional variable properties like `default`, `choices`, and `isSecret`. A regional setup uses the first two:

```json
{
  "type": "streamable-http",
  "url": "https://api.example.com/{region}/mcp",
  "variables": {
    "region": {
      "description": "Deployment region",
      "isRequired": true,
      "choices": ["us-east-1", "eu-west-1", "ap-southeast-1"],
      "default": "us-east-1"
    }
  }
}
```

In this entry, `choices` lists the three regions and `default` names `us-east-1`. The `region` value fills the `{region}` placeholder in the URL path.